**Timeline: how Claude became the default in Magnific's agents**

**Early stage.** Magnific, based in Málaga, Spain, began with standalone generative tools. It grew into a platform that integrates image, video, audio and 3D models from many providers, with collaborative workflows and custom agents on top.

**April 2026.** The AI creative platform relaunched from Freepik as Magnific. Anthropic's case study credits it with more than 250 million library assets and over a million paying subscribers.

**Before the switch to Claude.** Magnific's own evaluations showed its agent finishing just 18% of multi-step tasks fully end to end. Studios lost time and credits and went back to chaining tools by hand. Hand-written guardrails and retries raised the cost of every addition to the agent and left the failure in place, so the company couldn't confidently offer end-to-end agentic work to enterprise customers.

**Model selection.** Being multi-model by design, Magnific tested frontier and open models side by side. Its human evaluators score a fixed set of creative tasks blind, setting Magnific's agent on different models against other creative agents on the market.

**July 2026.** Claude Opus became the default for enterprise users of Magnific's main agents. It had led on complex creative tasks, and in production it called tools more reliably and held closer to briefs. The case study doesn't say which Opus version produced those results.

**At the time of the case study.** Claude Opus 5.5 and Claude Sonnet 5.5 power both the Magnific Agent and Spaces, the company's node-based creative canvas.

**In progress.** Magnific was working with Stripe to add agentic payments to its MCP server, through which Claude users reach Magnific's tools. The route is the Machine Payments Protocol, an open standard Stripe co-authored so that agents can pay for services themselves.